Raymond wants different Claude settings for the paralegals in his public defender's office than for everyone else. He looks for them on the Config page in Claude for Government and finds no such team to select.

Config can set values for the members of a directory group, which is a group that the identity provider has pushed to Claude for Government over SCIM. Groups appear on the Config page only once the directory has pushed them, so Raymond first asks the identity team to push the paralegal group.

After that, he goes to **Settings > Config** in the admin portal and chooses the group in the scope bar, the bar that says whose settings are being edited. With the paralegals shown there, the values he saves are that group's settings.